**We keep our internal docs in Coda and were thinking about moving to Notion. Which wiki-style tools does Anthropic's product-management plugin name?**

Both appear, in different roles. The product-management plugin in anthropics/knowledge-work-plugins puts documentation tools in its knowledge base category, written in the plugin's files as `~~knowledge base`, a placeholder for whichever such tool you connect. Notion is the MCP server that the plugin includes for this category. Coda is listed under other options, alongside Confluence and Guru. The plugin's CONNECTORS.md says that any MCP server in a category works, so Notion being the included server doesn't by itself rule out staying on Coda with a Coda server connected.